**`chunk_by_char`: size-based chunking with overlap in Python**

`chunk_by_char` is a basic Python function that splits text by character count for a RAG (Retrieval Augmented Generation) pipeline built with the Claude API. It takes `chunk_size` characters (default 150), then steps back by `chunk_overlap` characters (default 20) before starting the next chunk, and it stops when a chunk reaches the end of the text.

```python
def chunk_by_char(text, chunk_size=150, chunk_overlap=20):
    chunks = []
    start_idx = 0
    while start_idx < len(text):
        end_idx = min(start_idx + chunk_size, len(text))
        chunk_text = text[start_idx:end_idx]
        chunks.append(chunk_text)
        start_idx = (
            end_idx - chunk_overlap if end_idx < len(text) else len(text)
        )
    return chunks
```